**Withdrawing a tool and explaining why, in two messages**

An agent on the Claude Messages API might remove a search tool mid-conversation and also tell the model, for one turn only, that search is gone. These need two system messages. The removal uses a `tool_removal` block (tool changes are in beta) in a `role: "system"` message without `clear_at`. The one-turn note goes in its own message with `clear_at: "next_user_message"`, sent with the `mid-conversation-system-clear-at-2026-08-21` beta header.

Merging them gives a 400 error, because that second kind, the turn-scoped system message, is text-only. The same error follows if it holds a `tool_addition` block or sets `output_config`.